One enabled tool's description goes to the model up front, a second enabled tool's description is held back initially, and the rest of the server is off. The beta MCP connector in the Claude Messages API expresses that for a Model Context Protocol (MCP) calendar server as follows:

```json
{"type": "mcp_toolset", "mcp_server_name": "google-calendar-mcp", "default_config": {"enabled": false, "defer_loading": true}, "configs": {"search_events": {"enabled": true, "defer_loading": false}, "list_events": {"enabled": true}}}
```

The first tool is `search_events`, whose entry cancels the deferral. The second is `list_events`, which gets `defer_loading: true` from `default_config`. This is the mixed pattern: an allowlist with per-tool configuration.